A developer building a science app for teenagers notices that students leave whenever an on-demand chart takes too long to appear. Solvely.ai, an AI learning platform, dealt with this kind of wait. As its platform evolved, Solvely found that Claude's coding abilities let it build new features, including real-time interactive visualizations. According to Anthropic's case study, Claude Sonnet 3.7's improved performance accelerated these capabilities and cut generation time from minutes to seconds. The case study calls that reduction critical for keeping Solvely's young user base engaged. For the developer, Solvely's case shows a company using Claude to build such visualizations and seeing the wait shrink with Claude Sonnet 3.7.